**Refusing subagent resumes on older Claude Code versions**

Stopping a finished or stopped subagent from running again takes a different approach on Claude Code versions older than v2.1.299. A mod's `agent.spawn` hook wasn't run for resumes there, as the event for a resumed run requires v2.1.299 or later. The mod acts on the tool call instead: Claude resumes a subagent by messaging it with `SendMessage`, and the mod refuses those calls by matching that tool in a `tool.call` hook.